**What's the `scan` object on a plugin scan override event, and can I count on it being there?**

The `scan` object belongs to the `claude_plugin_security_scan_override_updated` activity, which the Claude Compliance API (`GET /v1/compliance/activities`) records when an administrator allows a plugin version despite its security scan's verdict, or when that allowance is revoked. It is a snapshot of the security scan in effect for that plugin version at that moment.

Don't rely on its presence. The field is optional, and it is null when the version had no scan or when the scan's result could not be read. Its own `scan_id` differs from the event's `scan_id` when a newer completed scan had replaced the allowed one, or the allowed scan was no longer on record.